**Case study: a refactoring agent that works only on code**

A developer using Anthropic's Rust SDK wants a Managed Agents (beta) agent that renames functions and tidies modules. Nothing in that job calls for looking things up online, so web fetch and web search stay off; these two tools are meant to be turned on only when the work needs the web.

The developer builds the agent toolset, the bundle of tools created with `BetaManagedAgentsAgentToolset20260401Params::new()`, in two parts:

```rust
use anthropic::types::beta::agents::{
    BetaManagedAgentsAgentToolset20260401Params,
    BetaManagedAgentsAgentToolsetDefaultConfigParams, BetaManagedAgentsPermissionPolicy,
    BetaManagedAgentsWebFetchToolConfigParams, BetaManagedAgentsWebSearchToolConfigParams,
};

let toolset = BetaManagedAgentsAgentToolset20260401Params::new()
    .default_config(
        BetaManagedAgentsAgentToolsetDefaultConfigParams::new()
            .permission_policy(BetaManagedAgentsPermissionPolicy::auto()),
    )
    .add_config(BetaManagedAgentsWebFetchToolConfigParams::new().enabled(false))
    .add_config(BetaManagedAgentsWebSearchToolConfigParams::new().enabled(false));
```

The first part, `.default_config(...)`, sets the toolset's default configuration, and here it selects the `auto` permission policy. The second part is a pair of `.add_config(...)` calls, each aimed at a single tool, that disable web fetch and web search. The finished value is later handed to the agent's creation parameters with `.add_tool(toolset)`.

Choosing `auto` creates an obligation in the application. A tool call may pause until it is approved, and the code that streams the session's events has to respond, either by asking a person or by applying a rule the developer writes. For runs that no one is watching, the developer denies paused calls, and never writes a rule that allows all of them.

The developer creates this agent a single time. Agents are persistent, so each later refactoring run refers to the same agent by its ID.